**`SKILL.md` in a Claude Code plugin**

`SKILL.md` is the file that defines a skill in a Claude Code plugin. Each skill has its own subdirectory of `skills/`, and all `SKILL.md` files in those subdirectories load automatically. As shown in Anthropic's `plugin-structure` skill, the YAML frontmatter has `name`, `description` (when to use the skill) and `version`, and the instructions follow. A skill can also include scripts, references, examples or assets in subdirectories.

```markdown
---
name: Skill Name
description: When to use this skill
version: 1.0.0
---

Skill instructions and guidance...
```